A request that times out, or a server error in the 5xx range, is a retryable outcome when a Claude Enterprise organization deletes a project in the new projects experience. The correct response is to send the same request again, using backoff between attempts. One condition comes first: if the response carries `x-should-retry: false`, leave it alone. This is how a client should treat those failures from Delete project in the Compliance API.